A data platform engineer's trace export sends two request headers, and the collector no longer needs the second. She wants it gone without rebuilding the export.

With the Anthropic Terraform provider's `anthropic_beta_telemetry_destination` resource, adding, changing or removing a header takes two edits. She changes the `headers_wo` map in the configuration, and she also changes `headers_wo_version`. The second edit is needed because Terraform doesn't store header values and can't tell when they change.

```terraform
headers_wo         = { authorization = var.collector_auth }
headers_wo_version = 7
```

The version can be any number, as long as it differs from the previous one, and it is not itself sent to the API. When it changes, the provider sends every configured header in place and removes the others. The map therefore has to list every header she wants to keep.